**Worked example: reading a context breakdown**

The Claude Cookbook's context engineering notebook (March 20, 2026) ran a research agent with no context management over eight documents. The run finished in five turns with 335,279 tokens of context per API usage, and it stayed inside the 1M-token window (the size offered by Claude Sonnet 4.6 and Claude Opus 4.6) without meeting a hard limit.

API usage supplied the total, and the notebook estimated how it divided among content types. Each bucket's character count was divided by 4 (`chars // 4`) for a rough token figure, and the figures were then rescaled so that their sum matched the reported size. In this Python fragment, `breakdown` maps each bucket label to a `(count, approx_tokens)` pair:

```python
api_total = 335_279
total_est = sum(tok for _, tok in breakdown.values())
scale = api_total / total_est if total_est else 1.0
for label, (count, tokens) in breakdown.items():
    scaled = int(tokens * scale)
    pct = 100 * tokens / total_est if total_est else 0
```

The result was:

| Bucket | Approx. tokens | Blocks | Share |
|---|---|---|---|
| File-read results | 322,946 | 8 | 96.3% |
| Tool-call records | 6,287 | 10 | 1.9% |
| Agent reasoning text | 5,660 | 5 | 1.7% |
| User/task prompts | 357 | 1 | 0.1% |
| Other tool results | 26 | 2 | 0.0% |

Only the overall total came from the API. The per-bucket numbers are scaled approximations, useful for their proportions.

Eight blocks of file contents accounted for nearly the whole window. Late in the run the model was carrying those hundreds of thousands of tokens on every turn, and most of them belonged to documents that the agent had already processed and recorded notes about.